**`client.beta.files.list` with `scope_id` in Claude Managed Agents**

In the Anthropic Python SDK, `client.beta.files.list` called with `scope_id=session.id` returns the files tied to one Claude Managed Agents session, meaning one running agent instance. The Files API is a separate beta feature, so `scope_id` also needs the Managed Agents beta header. In the Claude Cookbook data analyst agent (published April 8, 2026), the result held both the agent's `report.html` and the mounted input `sales_data.csv`. Code therefore has to choose the wanted file by its `filename`.

```python
outputs = client.beta.files.list(scope_id=session.id, betas=["managed-agents-2026-04-01"])
for f in outputs.data:
    print(f.filename, f.size_bytes)
```